**Detecting a single standard category such as CSAM or violence**

For standard detection of one category of content, CSAM or violence for example, dedicated classifiers are the right choice. That advice comes from the README of "Content policy enforcement with Claude" in Anthropic's claude-cookbooks repository, which describes its own design as the wrong tool for such work. The design in question has three parts: a compiler in which Claude turns policy clauses into rules, an extractor in which Claude reads content into typed fields, and a rule engine that makes no model calls and issues the verdict.